**What a client-run tool can return to a Managed Agents session**

Output from a tool that the client ran for a Managed Agents session (beta, `self_hosted` environments only) is not limited to text. Four block types are accepted: `BetaManagedAgentsTextBlock`, `BetaManagedAgentsImageBlock`, `BetaManagedAgentsDocumentBlock` and `BetaManagedAgentsSearchResultBlock`. They go in an array named `content`, which may be omitted. An `is_error` flag and a `session_thread_id` may be included or left out too. All three are fields of the `user.tool_result` event.